After two weeks of delegating, a school office manager named Carol has a sticky note on her monitor listing what she asked her assistant agent to do and what came back. She updates it by scrolling through old messages.

Carol uses Claude Duet (research preview), a proactive agent with a standalone app for iOS and Android, and the phone app already organizes this. Three tabs sit at the bottom of the screen:

- **Chat** holds her main conversation thread.
- **Tasks** lists what Claude Duet is working on and highlights items that need her input.
- **Make** is where finished work, such as a slide deck or a research brief, shows up.

She can also add channels, which are separate spaces for different topics. With the tabs, she can drop the sticky note: she looks in Tasks for work in progress and in Make for results.